A dog groomer has a regular whose spaniel used to come in every six weeks and hasn't appeared for five months. She wonders whether that is a lull or a lost client, and she wants a rule she can apply to her whole book.

The `churn-signals.md` reference in the review-reputation skill of Anthropic's Small Business plugin gives one, for any customer with three or more orders or jobs:

```
their normal interval = median gap between their own orders
quiet                 = current gap > 2× their normal interval
gone                  = current gap > 3× their normal interval
```

With a six-week normal interval, the spaniel's owner becomes quiet after twelve weeks and gone after eighteen. Five months is past that second line. The skill's own table gives the same case, M. Alvarez at 6 weeks normal and 5 months out, as "Gone — win-back." The rule depends on having at least three orders or jobs to measure.